A Claude Code skill is a folder containing a `SKILL.md` file of instructions, and the place where you save that folder controls which sessions load it. A skill saved under your home directory is available in every project you open. A skill committed to a repository is shared with everyone who works in that repository. To reach a whole team, you distribute the skill through a plugin or through managed settings.